The default litigation hold notice template in the legal-hold skill, part of the litigation-legal plugin in Anthropic's claude-for-legal repository, is the notice drafted for each custodian when no house template is configured. A custodian is a named person likely to hold material relevant to the matter. The template is headed "PRIVILEGED & CONFIDENTIAL — ATTORNEY-CLIENT COMMUNICATION". It gives a one-sentence description of the dispute or investigation that avoids prejudicial detail. Numbered scope items follow, and the custodian must preserve them effective immediately.

```
EFFECTIVE IMMEDIATELY, you must preserve:

1. All documents, emails, text messages, Slack/Teams messages, and other
   communications relating to [scope bullet 1].
2. [scope bullet 2]
3. [scope bullet 3]
```